**Q: I'm building fallback logic between Claude Sonnet 5.6 and a few other Claude models. Should I strip out the thinking blocks before switching models, so that I don't pay for reasoning the next model can't use?**

There's no need to. Thinking blocks hold the model's reasoning from earlier turns, and the Messages API filters them for you. It drops the blocks that the target model can't read, and it doesn't bill for the dropped blocks.

So keep sending the full conversation history whenever a router, a rollback or a fallback moves a conversation to another model. This holds in both directions: when a conversation moves to Claude Sonnet 5.6 and when it moves away from Claude Sonnet 5.6.